A startup's only DevOps engineer, Tomás, has one afternoon to get the same Claude Code rules onto every developer laptop. He assumes he has to learn a new policy language first.

He doesn't. The quickest way to put a Claude Code policy on each machine is a file named `managed-settings.json`. It holds the keys he has decided to enforce, written in the same JSON shape as an ordinary `settings.json`:

```json
{
  "permissions": {
    "disableBypassPermissionsMode": "disable"
  }
}
```

Before adding a key, Tomás looks it up in the Claude Code settings reference, where each entry says whether a managed source can set it. He then saves the file in the operating system's system directory on each machine. A team whose devices are under MDM, or whose developers run cloud sessions, should compare the delivery mechanisms before settling on the file.